**My custom skill is just one Markdown file with no scripts. I thought Claude only takes ZIPs, so do I really need to wrap it in an archive?**

You don't. The skill upload in claude.ai and the Claude desktop app takes three kinds of file: a ZIP with the skill folder at its top level, a `.skill` file, or one `.md` file. The single `.md` file needs frontmatter containing both the `name` and `description` fields, for example:

```markdown
---
name: brand-guidelines
description: Apply Acme Corp brand guidelines to presentations and documents, including official colors, fonts, and logo usage.
---
```

On Team and Enterprise plans, skills must be turned on and your organization's settings must allow uploads.